Someone reviewing a codebase may find that one file names a Haiku model with a numeric suffix and another names it without, and wonder whether two models are in play. On the Claude API, both spellings lead to Claude Haiku 4.5. The version with the suffix, `claude-haiku-4-5-20251001`, is the pinned snapshot and serves as the model ID. The version without it, `claude-haiku-4-5`, exists for convenience as an alias and resolves to that same snapshot.